**Pushing task status from an MCP server**

Polling with `tasks/get` is not the only way for a Model Context Protocol (MCP) client to learn how an asynchronous task is going. Servers that implement the Tasks Extension (SEP-2663, created 2026-04-27) are allowed, though not required, to send status updates on their own, alongside answering polls. The params of such a message are typed as the intersection of `NotificationParams` and `Task`:

```typescript
export type TaskStatusNotificationParams = NotificationParams & Task;
```

The method name of the pushed message is `notifications/tasks`.